How often each part of a Claude prompt changes helps decide the caching method. First move reusable content (frequently used tool definitions, system instructions, background information, large contexts) to the front, where it performs best, and plan to review hit rates regularly. If sections update on different schedules, place `cache_control` on individual content blocks; these are explicit breakpoints. For a multi-turn conversation, begin by letting the Messages API handle the breakpoint through one top-level `cache_control` field, the mode called automatic caching.